The open-run limit in Claude Managed Agents (beta) caps how many dynamic workflow runs a session has open at the same moment: 10 by default. The server sets it and it is not configurable. Idle runs count, so a run paused at the session's budget or by an interrupt still holds a place. The limit applies only to simultaneous runs; over its whole life a session may start runs without any cap on the total.